**Q: Funny thing: my MCP tunnel client's diagnostic (Claude Enterprise, behind a forward proxy) failed authentication once and passed on the next run, with no changes. Is something flaky on our side?**

Not necessarily. A deployment at Anthropic can cause a brief failure, which shows up in the tunnel client's `doctor` output as an `auth` line starting with `FAIL`. That's why the first response to a `FAIL` is to run the same command again before changing anything.

A repeat failure is the one to investigate. Check the forward proxy's address, check the forward proxy's settings, and look up the message among the tunnel client errors. After fixing the cause, run `doctor` again. The check passes when both `relay.anthropic.com` hostnames have `auth` starting with `OK` and a `path` line naming the proxy.